Priya routes her terminal coding sessions to another vendor's model through her company's setup. After an update, a long refactoring session filled up and then failed on every turn until she wiped the conversation.

The cause is a change in Claude Code 2.1.323. When Claude Code doesn't recognize a model ID, it has to assume a context window, the amount of text the model can hold. That assumption went from 200K to 1M. On other vendors' models with a smaller window, a session that has filled can fail every turn until `/clear`.

Priya has two controls. She can use `/autocompact` to compact earlier, or she can keep the 200K assumption:

```
CLAUDE_CODE_DISABLE_1M_CONTEXT=1
```

The changelog advises setting this variable before such sessions fill, so Priya sets it before starting work.